An `mcp_servers` entry in Claude Managed Agents (beta) declares one MCP server on the agent through a `type`, a `name` and a `url`. Names must be unique, and an agent can list up to 20 servers.

```json
{ "type": "url", "name": "github", "url": "https://api.githubcopilot.com/mcp/" }
```

Credentials arrive in a different request. Vault credentials, which cover MCP auth and environment variables, are passed at CreateSession through the optional `vault_ids` array, for example `["vlt_abc123"]`.